A new postdoc choosing a project cannot tell whether it is her best option, and she wants concrete next steps rather than a verdict alone. The Impact Assessment Document from the Optimization Function Selection skill in Anthropic's bio-research plugin ends with a comparative table of four rows: her project, two benchmarks and one alternative. Each row gives the project type, an X-score and a Y-score (Low, Medium or High on the two evaluation axes), plus notes: key strengths for hers, what she can learn from each benchmark, and why she is not pursuing the alternative. Three action items follow: a specific step to strengthen the X-axis score or argument, one to strengthen the Y-axis score or argument, and communication alignment with key stakeholders. The skill holds that "Even rough comparison beats ignoring impact."